Programmatic tool calling on the Claude API means a client `tool_use` block comes from code running in the `code_execution` tool, not from Claude directly. Its `caller` field names the `code_execution` block that made the call. That code has already started and is paused. Send the `tool_result` blocks plus the `id` from the response's `container` field, and execution resumes; no deferred tool is being started. The `code_execution` result block arrives when the code completes, which can take more than one round of tool results.